**`baseline.jsonl` (Claude Cookbooks latency optimization results)**

`baseline.jsonl` is the uncached data file in the `latency_optimization/results` folder of the anthropics/claude-cookbooks repository. None of the requests behind its lines carried `cache_control`, and its `caching` field therefore says "off". It covers 1 setting over 3 rounds. All 462 task attempts that were run count, and no rule left any of them out.